A freelancer's desktop agent worked well on a scratch machine, and he now plans to let it read customer emails and web pages on a machine that matters. He wonders what changes.

With the beta computer toolset of the Anthropic TypeScript SDK (`computer_toolset_20260801`), what is on the screen steers the model. A page, a document or a message can try to make it type into the wrong window or trigger consequential actions. Before running his driver, a `BetaAbstractComputerToolset20260801` subclass, against anything but a throwaway machine, he takes three steps:

1. Isolate the desktop in one container or VM per session, with no credentials or host mounts and limited egress.
2. Gate consequential actions with `confirm`, the callback asked before each call runs.
3. Treat the screen as untrusted, and never execute, store as trusted or forward its contents unchecked.